**We self-host Claude Managed Agents. I assumed its console was just platform.claude.com pointed at our server. Is that right?**

No, they are two separate things. The Claude Console is the site at platform.claude.com. The console on a self-hosted Claude Managed Agents server is a different webpage, which your own server serves at the same address as its API, for example `https://cma.example.com/`.

The self-hosted console shows only what is on that server, such as its agents, sessions, environments, credential vaults, memory stores, and skills. To look at a session that runs on your self-hosted server, open your server's address in a browser and sign in through your identity provider.